Luis runs a small translation bureau and writes his instructions for Claude from a blank page each time. He remembers hearing in 2024 that Anthropic had released something to help draft such instructions, but he cannot recall its name or when it came out.

The tool was Anthropic's Prompt Generator, which was introduced on May 10, 2024. A prompt is the text of instructions given to Claude, and the tool's purpose was to help users create high-quality prompts tailored to specific tasks. That purpose matches Luis's need, because he wants instructions shaped for one particular job, such as translating product descriptions, rather than a general request.

The date and purpose come from an evaluation answer in the Claude Cookbook guide "Retrieval augmented generation", published July 2, 2024, so they describe the Prompt Generator as it was reported at that time.